The next-steps plugin generates its suggestions on the `turn.complete` hook. At that point it calls `$.model.fork`, which forks the session, and it asks the fork for likely next prompts. The fork shares the session's prompt cache. For that reason, the plugin's README puts the cost of the request at about one short reply. The prompts that come back are the ones later shown above the input box.